`BetaMonetaryAmount` is the Anthropic Rust SDK type that states how much money a Claude Managed Agents (beta) session budget allows. Its builder takes two settings. `.amount(...)` receives a string that counts cents, and `.currency(...)` receives `BetaCurrency::Usd` for US dollars. The finished value is passed to `BetaManagedAgentsBudget::limit(cap)` when the session is created.

```rust
use anthropic::types::beta::{BetaCurrency, BetaMonetaryAmount};

// $25.00
let cap = BetaMonetaryAmount::builder().amount("2500").currency(BetaCurrency::Usd).build();
```